**How late can a Security posture activity appear and still get caught by a properly built SIEM integration?**

Up to 14 days after its `created_at`, provided you run a daily re-read. The setup for reading these activities from the Compliance API Activity Feed uses one loop on two schedules. The frequent run looks back 4 hours. Once a day, run the same loop with a look-back window of 15 days instead:

```text
query = activity_types[]=org_security_control_attestation_updated
      & created_at.gte={now - 15 days}
      & order=asc
      & limit=5000
```

Paging and deduplication on `id` work as in the frequent run. This daily pass supplements the 4-hour runs rather than replacing them, and it also picks up activities missed when those runs failed or stopped for longer than 4 hours.